A team's code-migration tool already runs on Claude Fable 5.1, and its maintainer fears that moving to the newer model means relearning how every request is shaped and recounting every prompt's size.

Claude Fable 5.2 (`claude-fable-5-2`) keeps Claude Fable 5.1's API surface on the Claude API. Thinking is always on, and effort defaults to `high`. Prefill, meaning writing the start of the model's reply yourself, is unsupported, and so are sampling parameters. Forcing a tool through `tool_choice` returns a 400. A response can end with the `refusal` stop reason, so the existing handler stays.

Size estimates carry over too, because the tokenizer is the same, as are the 512-token cache minimum, the 1M context and the 128K max output. The maintainer's remaining work is Claude Fable 5.2's four breaking changes, which concern history editing, thinking-block readers, the computer use tool and advisor choice.